`created_at` and `updated_at` are the two timestamp attributes of the `anthropic_skill` data source in the Anthropic Terraform provider, which is public beta software. Both are read-only and have the type String. `created_at` holds an ISO 8601 timestamp of when the skill was created, and `updated_at` holds an ISO 8601 timestamp of when it was last updated.

```hcl
output "skill_created_at" {
  value = data.anthropic_skill.example.created_at
}
```